**Our console hooks aren't running on one computer, and it ignores the AWS profile name too. Are these related?**

They can be, because both depend on one condition. Claude Code in the terminal applies certain Enterprise Admin Console values only on a computer that accepts your organization's commands. That covers `hooks` and `statusLine` in the JSON on the **Claude Code** page, plus these console fields:

- **Helper script**
- **AWS profile name**
- **AWS config directory**
- **GCP credentials file path**
- **OTLP headers helper script**

A computer accepts your commands when its managed settings name your organization in `forceLoginOrgUUID`. Otherwise it accepts them in a user account only if no other organization's commands ran in that account in the last 30 days. Separately, `hooks` and `statusLine` need Claude Code 2.1.336 or later.